Debugging her first agent that lets Claude script its own lookups, Adaeze prints a response and finds two tool-like blocks with different ID prefixes. She cannot tell which one her code should run.

This layout appears with programmatic tool calling (PTC) in the Claude API, where Claude writes code that calls tools from the code execution environment (beta messages API, `advanced-tool-use-2025-11-20`). In the Claude Cookbook's Python tutorial of November 24, 2025, the first response from `claude-sonnet-4-6` had `stop_reason` `tool_use` and three content blocks:

1. A text block announcing the plan.
2. A server tool use block, with ID prefix `srvtoolu_` and caller `direct`, holding the Python code that Claude wrote.
3. A `get_team_members` tool use block, with ID prefix `toolu_` and input `{"department": "engineering"}`, whose caller was the code execution environment.

The client ran the third block's tool locally and returned a `tool_result` carrying that block's ID.